`Run this command now? [y/N]` is the confirmation prompt that `claude plugin install` in Claude Code shows for certain plugins. It appears when the plugin's marketplace entry runs a command to install the plugin, or when the entry sets a `headersHelper` for the plugin's download. Claude Code prints the command first and then asks the question. Most plugins install with no prompt at all.